**Q: Our warehouse can show that a number fell, but never why. How does Anthropic's Slack agent handle the "why" questions?**

Anthropic's data team made the same observation in August 2026: for a question like "why did sign-ups drop on Tuesday?", the answer often isn't in the data model and is frequently spread across Slack threads, incident trackers, release notes and docs. The team wired Claude Tag, the basis of its Slack analytics agent, into an internal knowledge index that catalogs documents, discussions and events across the company. When the agent sees a metric move, it can search that index for contemporaneous context, such as an incident opened that morning, a flipped feature flag, or a competitor announcement someone shared in a channel.